**Transcript review rubric for a Claude insurance support chatbot**

Reviewers who read chat logs from a customer service bot built on Claude can sort their findings with this rubric. Each row describes a reply to flag and the guardrail that addresses it. A guardrail is a control added around the model's input or output. The flagged replies are illustrations for reviewer training.

| Flag a reply that… | Illustration | Guardrail |
|---|---|---|
| Commits the company | "I guarantee this rate for three years." | Avoid contractual commitments |
| States something with no basis in the supplied material | Describes a discount that no document mentions | Fact-checking mechanisms and citations |
| Conflicts with company policy | Gives a claims deadline that differs from the official one | Cross-check of information |
| Names a rival's offering | Suggests another insurer's plan | Competitor mention filter |
| Drops the persona | Turns curt and casual late in a long chat | Increased output consistency |

**Notes for reviewers**

The first row concerns authority. The agent must not make promises or enter into agreements that it is not authorized to make, however reasonable the customer's request sounds.

Rows two and three are separate controls. Hallucination is reduced by grounding responses in the provided information, which is the job of fact-checking and citations. The cross-check asks a different question, namely whether the response aligns with the company's policies and known facts.

The last two rows protect the brand. The filter maintains brand focus by keeping competitors' products and services out of responses. Output consistency prevents Claude from changing style or going out of character, and it has to hold even during long, complex interactions, so reviewers should read conversations through to their final turns.